**How do I get past `grant_required` when creating a workspace with a customer-owned bucket? I'd like to know the order of steps.**

The order depends on whether your organization has Legacy Zero Data Retention (ZDR). Under Enterprise Frontier Safeguards (EFS, in beta), an Anthropic approval that names only specific workspaces doesn't cover a new one. The Admin API's Create Workspace request can therefore fail with `grant_required`, and the workspace isn't created.

If your organization has Legacy ZDR, contact your Anthropic account team.

Any other organization takes three steps:

1. Create the workspace without a bucket.
2. Ask your Anthropic account team to have that workspace approved.
3. Attach the bucket by updating the workspace with `POST /v1/organizations/workspaces/{workspace_id}`.